**Q: Testing my Claude Code webhook channel and curl says "connection refused". It worked in my last session. Any ideas?**

Two causes explain that error. Either the port isn't bound yet, or a stale process left over from an earlier run is still holding it. Check what is listening on the port, for example 8788:

```bash
lsof -i :8788
```

If an old process turns up, stop it with `kill` first and only then restart your Claude Code session. You don't launch the server by hand: a channel is an MCP server that Claude Code spawns as a subprocess, and its HTTP listener starts automatically on the configured port. During the channels research preview, restart with `claude --dangerously-load-development-channels server:webhook`.